**Leadfeeder in the Claude Marketplace: An Overview**

Leadfeeder is a connector listed in the Claude marketplace on claude.com, where it carries the tagline "Find, enrich, and act on the companies on your site". According to its marketplace listing, Leadfeeder shows a user two things: which companies are visiting the user's website, and how well each of those companies fits the user's ideal customer.

The three verbs of the tagline correspond to the requests that a user can make once Leadfeeder is connected to Claude. These requests are written in plain language. For finding, the user can ask for the right-fit companies showing interest this week and can ask what those companies viewed. For enriching, the user can ask for the right contacts to be added to those companies. For acting, the user can have lists built and tagged. One further request, checking usage, is also available in plain language.

Leadfeeder positions the connector by where the work begins. Its listing says, "Start from the demand your website already creates, not a cold database." In that framing, the companies already visiting the site are the starting material, and fit with the ideal customer is the measure used to pick among them.

Access runs through the user's own Leadfeeder account. A person signs in with that account to use the connector, and the listing states that the person stays in control of what the assistant can do.